**What ends an MCP Inspector load test**

An MCP Inspector load test can end on time, on a call count, or on the earlier of the two when both limits are given. With neither limit given, new calls stop starting after 10 seconds. The time limit blocks only new calls, so anything in flight at that moment is allowed to complete. Alongside `--load`, the time limit in seconds is `--load-duration <sec>`, and the number of calls to start is `--load-requests <n>`.